A small agency has just made Tomasz responsible for the client projects it runs on Railway. He lists what he has to look after: the running apps, their separate environments, the releases, the data stores, uploaded files, domains and monitoring. His question is how much of that he can reach from Claude Code.

The Railway plugin for Claude Code names seven areas that it manages on Railway: services, environments, deployments, databases, object storage, networking and observability. Each item on his list falls under one of those. The plugin takes requests in natural language, so a networking job can be phrased as "Set up a custom domain for my frontend", and an observability question as "Show me the logs for my API service from the last hour".